**The environment selector and which environment a session uses**

The environment selector shows which cloud environment a Claude Code cloud session uses when you have more than one and start the session yourself in the Desktop app, the mobile app, or at claude.ai/code. If you haven't picked an environment, an organization default set by an Owner fills the selection. Threads in a project are an exception: they use the environment from the project's settings. When **Default** is the only environment available, every session runs in it.